If you built the IAM roles for your Amazon S3 customer-owned storage with your own tooling, a switch to another KMS key ends with registering and activating the bucket a second time. Three updates come before that in Enterprise Frontier Safeguards (beta): role access to the new key, that key's policy, and the bucket's default encryption. All of it follows an initial step, which is to delete the existing registration, called External Storage.